Acronyms stay together when the Anthropic Java SDK names a Claude tool after its Java class. In `MyJSONParser`, the `J` follows a lowercase `y`, and the `P` sits between an uppercase `N` and a lowercase `a`, so both start new words: `my_json_parser`. `ParseJSON` splits only before the `J`, giving `parse_json`. Those two positions are the only ones that produce an underscore. The `U` in `S3Upload` follows a digit, so the result is `s3upload`. This camel-case to snake-case step is the SDK's tool name conversion.